A publishing coordinator at a research firm opens a draft in which ten pages of unbroken prose are followed by a block of charts at the end. That layout breaks the first assembly principle in the Task 5 (Report Assembly) reference of Anthropic's initiating-coverage skill, from the equity-research plugin in anthropics/financial-services. The principle holds that a good equity research report is "text-dense with lots of illustrating images", with a target of 60-80% page coverage. Every page should have both text and visuals. Charts should be interspersed through the text rather than grouped, averaging at least one per page, which the reference puts at 25-35+ charts for a 30-50 page report. Tables should break up large text blocks. Fixing the draft means spreading the charts among the prose pages.